Moving around a Go codebase intelligently, seeing diagnostics in real time, completing code and carrying out refactoring automatically are the capabilities that one Claude Code plugin offers for Go projects. That plugin is Go LSP (gopls), named after gopls, the official language server for Go that it brings into Claude Code.